**Q: We're finally moving our self-hosted Claude Managed Agents install off 0.15.0. Will our ops scripts that call `cma-onprem` keep working?**

Plan on editing them. Releases of self-hosted Claude Managed Agents after 0.15.0 use a different name: what you know as `cma-onprem` becomes `cma-server`. The rename applies to anyone upgrading from 0.15.0 or an earlier release.

Search for the old name in three places: scripts, imports, and alerts. Anything among those that names a command or an SDK helper package has to be updated to the new naming. Alerts are easy to forget because they often live outside the deployment repository, so include your monitoring configuration in the search.